Writing `Anthropic::UnionOf[T1, T2]` as a field type in the Claude Ruby SDK gives a structured outputs model a union, a field that can hold either of the named types. Structured outputs make Claude's response follow a JSON schema, and in that schema the union is mapped to the `anyOf` keyword.

```ruby
class Answer < Anthropic::BaseModel
  required :result, Anthropic::UnionOf[Float, String]
end
```

Here `result` is declared as a `Float` or a `String`. A union combines types, whereas `Anthropic::EnumOf` constrains a field to a list of specific values.